**When a firm needs more than data connections**

The head of research at an investment firm has analysts drafting memos in Claude with connected data platforms. She now wants ready-made frameworks for valuation work and expert help in getting forty people trained, and she has been considering writing an internal handbook herself.

Claude for Financial Services fits this need, because it adds expanded services on top of the ability to connect to financial data tools. It provides specialized Skills for institutional-grade analysis and frameworks, such as those for financial analysis or valuation. It also provides expert implementation support through tailored onboarding, training and best practices. The Skills address her wish for valuation frameworks, and the onboarding and training address the rollout. Financial data connectors may still require existing subscriptions or licenses with the underlying providers.